**The default test order for latency levers**

The default test order ranks Claude API latency levers, the changes meant to shorten a wait, by what they risk. It applies when no other priority, such as the user's request, sets an order. Request and display settings come first, since they aim to leave the model's abilities unchanged. Loop and output changes follow, because they alter what the model sees or writes. Tradeoffs come last: they give up dollars, capability or answers for seconds.